**Agent's notes need to survive into tomorrow's session. Which Managed Agents feature?**

My triage agent on Claude Managed Agents runs in a fresh session each morning. I want what it learned on Monday to be available on Tuesday.

**Answer:** Use a memory store. It is Managed Agents' persistent cross-session memory, and you attach it to a session as a resource with `type: "memory_store"`, the same way sessions take files and GitHub repositories as resources. Plan your layout around the limit: no single session can hold more than 8 memory stores. One caveat applies if your environment is self-hosted (`config: {type: "self_hosted"}`, where tools run in your own infrastructure): memory stores behave differently there than in a cloud environment.